**Security boundaries of the code execution sandbox**

The code execution sandbox, where Claude runs Bash commands and file operations for the Claude API code execution tool, enforces four boundaries. Internet access is completely disabled for security. Outbound network requests are not allowed. Isolation from the host system and from other containers is full. File access reaches no further than the workspace directory. Code that Claude writes there operates within all of these limits.